**Looking up the Claude Agent SDK API by language**

Someone embedding Claude Code's agent in an application needs API details for the language in use, and the Claude Code docs provide them separately. Python developers consult the Python SDK reference, while TypeScript developers consult the TypeScript SDK reference. Both are complete API references that come with examples. These two languages are the ones the Claude Agent SDK covers. From any other language, the route is running the Claude Code CLI as a subprocess with `-p` and `--output-format json`.